**Q: Our Claude Tag channel sessions run on Claude Code self-hosted runners, and the log's `auto mode server check` line shows `off reason=set_by_server`. Did we misconfigure something?**

Not necessarily. That line reports whether auto mode's server-side classifier review reached the session. If Anthropic hasn't turned the review on for your Claude Tag sessions, they can go without it and show `off reason=anthropic` or `off reason=set_by_server`. In that case, leave your setup as it is.

Otherwise, test again later, and report an issue with the session's ID if the reason repeats. Without the review, an auto mode session can stop for approval, have actions denied, or fall back to classifier requests that some accounts are billed for. The check needs Claude Code v2.1.341 or later on the runner and in the session; self-hosted environments are in public beta on Team and Enterprise plans.